Idle and finished are different states for a Claude Managed Agents session. A session can go idle midway through a task because it needs something from the client, and the client has to stay on the stream in that case. A Java loop using the Anthropic SDK's beta API separates the two cases by reading the idle event's stop reason and breaking only if it is something other than `requires_action`.

```java
for (var event : stream) { // Java SDK 3.3.0+
    if (event.isSessionStatusIdle()) {
        // requires_action: waiting on you, keep streaming
        if (!event.asSessionStatusIdle().stopReason().isRequiresAction()) break;
    }
}
```